A product analyst named Kwame has two agents built on the Claude Agent SDK for Python. One researches questions on the web, and the other works with files in its own folder. When he wants a view of the open pull requests and build results for his team's project, neither agent can reach that system, so he copies the information over by hand.

The limit comes from the tools. A web search agent can only search the internet, and a filesystem-based agent can only interact with its own filesystem. Real work often involves databases, APIs and specialized services beyond both.

Connecting an MCP server lifts that constraint. MCP (Model Context Protocol) is an open-source standard for AI-tool integrations. Kwame can define the official GitHub MCP server, pass it through `mcp_servers` in `ClaudeAgentOptions`, and permit its tools with `allowed_tools=["mcp__github"]`. That server needs Docker running and a GitHub Personal Access Token.